**Q: I've searched my refused Claude batch results for the fallback credit token so I can apply it to the retry. Am I looking in the wrong place?**

There's no token to find. In Message Batches, a refusal (a result with type `succeeded` and stop reason `refusal`, produced when a safety classifier declines the request) comes without fallback credit. The consequence shows up in prompt caching costs. When you resend the refused request to another model, that retry pays to write any prompt cache again, with no credit to apply. If your requests use a long cached prefix, such as a reference document shared across the job, count a fresh cache write on the second model when estimating what the retries will cost.